A museum registrar, Hamid, wants his Claude Code plugin to register an object in the catalogue system only when it is not already there, then attach extra details and hand back its identifier. One action alone cannot do all of that.

The plugin-dev toolkit's tool-usage reference, part of its mcp-integration skill, calls this the sequential tools pattern: several MCP (Model Context Protocol) tool calls chained one after another. Its example reads:

```markdown
Steps:
1. Search for existing items: mcp__plugin_api_server__search
2. If not found, create new: mcp__plugin_api_server__create
3. Add metadata: mcp__plugin_api_server__update_metadata
4. Return final item ID
```

Three different tools appear, each named in full in its own step. The creation step is conditional, running only when the search finds nothing. Metadata is added next, and the final item ID is returned last. Hamid substitutes the names of his own server's tools for the example ones.